**Stale directory IDs in a Compliance API integration**

Cached identifiers for organizations, roles and groups can go stale: someone deletes a role or group, or an organization is unlinked from the parent tree and drops out of what your key can read. To confirm, look for the ID in the corresponding list endpoint, then review recent organization, role or group activities in the Activity Feed. The Claude Compliance API reports a stale or nonexistent `org_uuid`, `role_id` or `group_id` as 404 `not_found_error`. The text includes the ID for organizations alone, while the others read `Role not found.` or `Group not found.`